**`test-command-performance.sh`**

`test-command-performance.sh` is the response-time script in the plugin-dev command-development testing guide (anthropics/claude-plugins-official). It takes a Claude Code slash command's name as its argument, loops five times and captures each start time with `date +%s%N`. It does not invoke the command or record the end time; those steps are manual. Afterwards it prompts for analysis of average response time and variance, and gives an acceptable threshold of under 3 seconds for fast commands.

```bash
for i in {1..5}; do
  echo "Run $i:"
  START=$(date +%s%N)

  # Invoke command (manual step - record time)
  echo "  Invoke: /$COMMAND"
  echo "  Start time: $START"
  echo "  (Record end time manually)"
  echo
done
```